**Annotated listing: an order lookup tool in the Anthropic TypeScript SDK (beta)**

This listing lets `claude-opus-5-6` call a local function through the Messages API. The numbered comments match the notes below.

```typescript
import { betaZodTool } from "@anthropic-ai/sdk/helpers/beta/zod"; // 1
import { z } from "zod";

const anthropic = new Anthropic();

const orderTool = betaZodTool({ // 2
  name: "get_order_status",
  inputSchema: z.object({ orderId: z.string() }),
  description: "Get the shipping status of an order",
  run: (input) => `Order ${input.orderId} has shipped`
});

const finalMessage = await anthropic.beta.messages.toolRunner({ // 3
  model: "claude-opus-5-6",
  max_tokens: 1000,
  messages: [{ role: "user", content: "Where is order A-1001?" }],
  tools: [orderTool]
});

console.log(finalMessage.content); // 4
```

**Note 1.** Two imports are involved because the listing describes the tool's input with Zod, a schema library. The `betaZodTool` helper comes from the SDK, and `z` comes from the `zod` package. Zod is one of two choices, since the SDK's tool helpers also accept JSON Schemas.

**Note 2.** The definition has four fields. `name` identifies the tool, `inputSchema` states the shape of its input, `description` says what it does, and `run` is the function that does the work. Here `run` receives an `input` object with an `orderId` and returns a string.

**Note 3.** The path goes through `beta.messages`, not plain `messages`. The tool runner removes the need for a hand-written loop: it routes the inputs that the model generates to the right tool and then returns that tool's result to the model.

**Note 4.** Putting `await` in front of `toolRunner()` yields the final message, and its `content` property holds the output.